An endpoint administrator plans to roll out a change so that Claude Code telemetry from company laptops shows which machine each session ran on. He assumes developers will see a message the next time they start Claude Code, so he drops the announcement from his rollout checklist. The announcement should go back in.

Setting `OTEL_RESOURCE_INCLUDE_HOST=1` makes Claude Code add two resource attributes to its OpenTelemetry export: `host.name`, the machine's name, and `host.id`, the machine's ID. Neither is included by default. When the variable comes from managed settings, Claude Code displays no notice to the people at those machines, so telling them falls to the administrator. His message should name both attributes, since a host name often contains a person's name and `host.id` identifies the machine in a lasting way.